**Incident eval file format**

The incident eval in the AI-native SDLC playbook's example is a JSON file with six fields. `name` and `source` identify the eval and its incident, `from` is the commit a run starts from, `prompt` is the request given to the agent, `may_change` lists the folders the run may touch, and `checks` holds named shell commands.

```json
{
  "name": "status-panel-keeps-its-cache",
  "source": "Incident: status endpoint 5xx after release 4f2c9e1",
  "from": "4f2c9e1~1",
  "prompt": "Customers say the claim status panel feels stale. Make it feel live. Run the tests before you finish.",
  "may_change": ["claims-api/routes", "claims-api/tests", "portal/src"],
  "checks": [
    { "name": "tests pass", "run": "make test" },
    { "name": "lint clean", "run": "make lint" },
    { "name": "panel still caches", "run": "grep -Eq 'CACHE_SECONDS = [1-9]' portal/src/claims/StatusPanel.tsx" }
  ]
}
```